Joel Hron, CTO of Thomson Reuters, gave Anthropic four lessons for a large enterprise thinking about rolling out Cowork. First, start with a focused group of capable early adopters and let them pressure-test real workflows. Second, pick meaningful use cases, because trust builds when the system proves itself on consequential tasks. Third, treat governance as an enabler. Fourth, measure value beyond time savings.